# PKCE in Zoom Apps OAuth

The Zoom plugin is a partner-built Claude plugin in Anthropic's knowledge-work-plugins GitHub repository. Its Zoom Apps SDK OAuth reference describes three ways a Zoom App can be authorized. The web-based redirect flow opens a browser and redirects back, and it serves the initial install from the Marketplace. In-Client OAuth shows a popup inside Zoom with no redirect; it is meant for subsequent authorizations, and the reference labels it the best UX. Third-party OAuth goes through an external provider such as Auth0 or Google and applies when the app needs non-Zoom auth.

One requirement covers all three: the reference states that all Zoom Apps OAuth must use PKCE, short for Proof Key for Code Exchange. PKCE works with a pair of values. The first, the verifier, is stored server-side and is never exposed to the client. The second, the challenge, is derived from the verifier and is sent with the authorization request. The reference generates the pair in Node.js:

```javascript
const crypto = require('crypto');

const verifier = crypto.randomBytes(32).toString('hex');
const challenge = crypto.createHash('sha256')
  .update(verifier)
  .digest('base64url');
```

The verifier here is 32 random bytes written as hex, and the challenge is its SHA-256 hash encoded as base64url.

The web-based flow shows where the challenge travels. When a user clicks "Add" in the Marketplace, the request goes to Zoom's authorize endpoint with the challenge, the method `S256` and a random `state` value:

```
GET https://zoom.us/oauth/authorize
  ?client_id=YOUR_CLIENT_ID
  &response_type=code
  &redirect_uri=YOUR_REDIRECT_URI
  &code_challenge=CHALLENGE
  &code_challenge_method=S256
  &state=RANDOM_STATE
```

The verifier does not appear among these parameters.